Two skills for converting spreadsheets sit side by side in Amara's folder, and one has just beaten the other in a blind comparison. They look similar at a glance, and she can't say how they differ as written.

Step 2 of the skill-creator plugin's Post-hoc Analyzer agent addresses this. The analyzer is told to read the winner skill's `SKILL.md` and key referenced files, then do the same for the loser skill. It identifies structural differences in four areas:

- clarity and specificity of the instructions
- patterns of script and tool usage
- coverage by examples
- handling of edge cases

This step concerns how each skill is written and equipped. How an agent behaved while running each skill is examined separately, in the next step, from the execution transcripts.